**Our weekly numbers discussion keeps stalling because only two of us know SQL. Can Claude Tag help the rest of us get a metric without waiting on them?**

Yes, provided Claude Tag is connected to your team's data warehouse. With that connection in place, anyone in the channel can ask Claude for a metric in the thread where the conversation is taking place, and the answer comes back in that thread as a chart. Writing SQL isn't required, so a teammate who has never touched a query can ask just as your two SQL writers can. The number shows up while the discussion is still going, which lets the team talk about the actual figure.